**Can thinking drops be left on permanently?**

Not as cover for a change that the code repeats. When the Claude API discards reasoning invalidated by a history edit, calls keep succeeding while the edit goes unfixed: caching breaks from the first dropped block, extra output tokens may go to rebuilding unreadable reasoning on each turn that changes something, and latency and quality can shift. Measuring, bridging the time until a fix (recorded as a stopgap) and planned drops are legitimate. The setting is `prefix_mismatch_behavior: "drop_block"` under beta `thinking-binding-controls-2026-08-01`; evaluate it on your workload first.